**Q: I manage Claude Desktop policy through the Claude apps gateway. Does it accept the newer plugin keys, and why do some desktops seem to ignore our `orgPluginSettings`?**

Claude Code 2.1.260, released September 3, 2026, added Claude apps gateway support for newer Claude Desktop keys in `desktop` policy blocks, including `userPluginMarketplacesEnabled` and `userPluginUploadsEnabled`.

The ignored setting may be a version matter. That release also changed the gateway to send `orgPluginSettings` in the list form read by Claude Desktop 1.15200.0 and later, and older desktops ignore it. Check whether the affected machines run an earlier Claude Desktop.

Watch your spelling as well: 2.1.260 made the gateway refuse to start, naming the field, when a `desktop` policy misspells a field in a nested object of a `managedMcpServers` or `orgPluginSettings` entry.